**Q: When my company covers the cost of a Claude API call itself, is there any reason to still tag it with the customer's profile?**

Yes. The `anthropic-user-profile-id` header makes a request count toward that user profile's usage regardless of who pays. Under Claude Platform's Linked billing (beta), you send every request for a customer as your operator service account with their profile ID in that header. The SDK sets the header from its user profile parameter, which is `user_profile_id` in Python. This call has no `billing_policy`, so you pay, unless Anthropic has limited your organization to billing customers, in which case the API refuses it:

```python
client = anthropic.Anthropic()

message = client.messages.create(
    model="claude-opus-5-6",
    max_tokens=1024,
    messages=[{"role": "user", "content": "Hello, Claude"}],
    user_profile_id="uprof_01HV9Z",
)
```